Priya runs operations for a small furniture shop and keeps her order-handling automations in a workflow tool that she opens in a separate browser tab. She spends most of her day in Claude and would like to reach those automations from the same conversation.

Her tool is n8n, and the Claude marketplace has a listing for it at claude.com/marketplace/plugins/n8n. The listing describes the plugin as "Access and run your n8n workflows". With it, a user talks to their own n8n instance directly from Claude. The listing names two kinds of work: creating and testing automations, and searching and managing resources like workflows, data tables and projects. For Priya, that covers both building a new automation and finding the ones she already has. The page carries an "Add to Claude" link, which opens in a new tab.